On Amazon Bedrock, the endpoint that you call decides which Anthropic Python SDK class you need. Either way, start by running `pip install "anthropic[bedrock]"`. If your application uses the `InvokeModel` API on the `bedrock-runtime` endpoint, import `AnthropicBedrock`. For the `bedrock-mantle` endpoint, the matching class is `AnthropicBedrockMantle`.

```python
from anthropic import AnthropicBedrock        # bedrock-runtime, InvokeModel
from anthropic import AnthropicBedrockMantle  # bedrock-mantle
```